**Finding a Claude Code background session that refused `/mcp`**

With no terminal attached, a Claude Code background session answers the `/mcp` settings list this way:

```text
Can't open MCP settings while no terminal is attached to this background session. This session now shows "needs input" in agent view — open it and run /mcp to manage servers, or use `/mcp enable|disable|reconnect <server>` to steer without the panel.
```

To rerun the command, locate the session in agent view and attach to it. From v2.1.216 on, a session that refused this command or `/install-github-app` is listed under **Needs input**.